Every earnings season, a buy-side analyst covering retailers opens each company's SEC filing and hunts through it for the operating metrics she tracks, then types them into her workbook one at a time. With many companies on her list, the chore eats most of a week.

The Daloopa connector in Claude for Financial Services fits her need. Daloopa supplies high-quality fundamentals and KPIs (key performance indicators) drawn from SEC filings. It reaches Claude through a Model Context Protocol (MCP) connector, so the analyst can ask for a retailer's fundamentals or KPIs in plain language and receive a response with source citations. Two things must be in place first: her firm needs Claude for Financial Services, and it needs a valid license to connect to Daloopa. The firm's dedicated implementation team helps make the connection.